Wanting a regional endpoint is one reason to pause before continuing with Enterprise Frontier Safeguards (EFS) setup on Claude models on Google Cloud (Google managed), where the feature is in beta. Another arises at linking time, when a second Anthropic organization of yours already uses the Google Cloud project. The third is the use of VPC Service Controls or domain-restricted sharing. In all three cases, a company offering EFS to its end customers takes the same first step, which is to ask its Anthropic account team.